Lucía follows a long Claude Code job from her phone while the office Wi-Fi drops now and then. She also tends to resume old conversations in a second terminal on the same computer, and she worries that doing so will cut off the session she is following.

Claude Code 2.1.232 changed Remote Control for both cases. After a network blip, Remote Control began to keep reconnecting for about 30 minutes, and it stopped dropping after a few blips spread across an hour.

Resuming a conversation also stopped silently taking Remote Control away from another Claude Code on the same machine that still has it. Moving it became a deliberate step; the Claude Code changelog's instruction is to "run `/remote-control` there to move it".